Raising `max_jwt_lifetime_seconds` on the Anthropic federation issuer fixes Workload Identity Federation exchanges that fail because a Microsoft Entra token lives too long. With Entra Workload Identity on Azure Kubernetes Service (AKS), the Claude Console wizard sets the value to `7500`. A tenant token-lifetime policy or Continuous Access Evaluation (CAE) can extend the `client_credentials` token past 7,500 seconds, and exchanges fail until the setting is raised to match. A longer accepted lifetime also keeps a leaked Entra token exchangeable for longer.